A shared request builder serves two features of a pub-quiz app: question writing on Claude Opus 4.6 and answer grading on Claude Opus 4.1. It caps the model's reasoning, tunes randomness, and for grading starts the model's reply with a few fixed words.

For Claude Opus 5.6, these have to go, since they can draw a 400 error:

- **Thinking budgets**, the caps on reasoning, are rejected. Thinking is always on; omit `thinking` or set its type to `"adaptive"`.
- **Sampling parameters** (`temperature`, `top_p`, `top_k`) are rejected and must be omitted.
- **Prefill**, meaning `messages` that end with a prefilled assistant turn, is rejected.

The first two removals apply to requests built for Claude Opus 4.6, 4.5 or 4.1. Dropping prefill is the added step for requests built for Claude Opus 4.5 or 4.1, which covers the grading feature.